**Worked Example: A Payroll Worry in the Small Business Plugin**

Consider a shop owner who has installed Anthropic's Small Business plugin and has payroll and several bills coming due. The steps below follow the behavior that the plugin's README describes.

**The request.** The owner types, "I'm stressed about making payroll." No skill name is needed. A plain description is enough for Claude to choose the right skill and guide the owner through it, just as "who owes me money?" or "a customer is angry" would be.

**The skills available.** The plugin's Finance group has 12 skills: payroll-prep, plan-payroll, pay-the-bills, ap-processor, invoice-chase, cash-flow-snapshot, close-month, month-end-prep, report-builder, report-pack, tax-prep and tax-season-organizer. Related requests include "Can I make payroll?", "Cash forecast", "Close the books" and "1099s".

**An illegible amount.** Suppose one bill has a total that can't be read. The plugin reports that figure as unreadable and never guesses it. Skills also read what they need for the run and write only what the owner approves.

**The approvals.** Every skill pauses before acting, and nothing is sent, posted, paid or written to the owner's systems without an explicit yes. Coding bills and paying bills are two separate approvals, so agreeing to the coding does not release a payment. Payroll is staged, and the owner presses the button.

**The review.** Whatever the run produces is not financial, tax, legal or HR advice, since the plugin only assists with small business workflows. The owner should review all outputs before using them and bring in a qualified professional where appropriate.